**Q: When should I still reach for subagents on Claude Platform?**

Anthropic lists three situations in its October 22, 2026 article "Building agents: When to fold subagents into your main agent loop," and any one of them is enough:

- A single agent loop hits measurable performance degradation from context bloat.
- Multiple tasks need to be tackled in parallel with fresh context windows that can be discarded once the task is done.
- A single agent struggles to select appropriate tools, or the system prompt contains conflicting instructions.

A subagent here means an agent with its own context window, tools, and instructions, run by a coordinator. Anthropic says subagents still have their place, including at the research frontier.